To lead Claude into refining a piece of visual art, one of Anthropic's skills presents a critique as something the user has already delivered. The quoted complaint begins "It isn't perfect enough" and goes on to demand pristine, masterful craftsmanship, as though the piece were about to hang in a museum. Claude reads this before its second pass over the canvas. The passage belongs to the "FINAL STEP" of canvas-design, a skill for .png and .pdf art published in the GitHub repository anthropics/skills.